Priya runs observability for a logistics company that deploys Claude Desktop to its staff. She wants a centrally set cap on how many characters a single telemetry attribute can carry, instead of trimming values after they arrive at her collector.

The setting she needs is a managed configuration key, meaning a value that administrators push to Claude Desktop. Version v2.31226.0, released on 2026-10-08, added `otlpAttrMaxChars`, the telemetry attribute length limit, which takes an integer. With MDM (device management through a plist or the registry), she sets it under that name. With a local file or bootstrap remote configuration, she nests it under `otlp` as `attrMaxChars`, replacing the placeholder with her integer:

```json
{
  "otlp": {
    "attrMaxChars": "<integer>"
  }
}
```

The key first shipped in v2.31226.0, so she checks that her fleet runs that release or a later one.